When a client project ends, Rafael's Go offboarding script has to deal with the vault that held the project's credentials. He recalls that deployments can only be archived and assumes the same limit applies here.

Vaults differ. The beta service `client.Beta.Vaults` in the Anthropic Go SDK offers both `Delete` and `Archive`, each taking a context, the vault ID and its own params struct:

```go
var del anthropic.BetaVaultDeleteParams
deleted, err := client.Beta.Vaults.Delete(ctx, vaultID, del)

// or
var arch anthropic.BetaVaultArchiveParams
archived, err := client.Beta.Vaults.Archive(ctx, vaultID, arch)
```

`Delete` sends DELETE /v1/vaults/{vault_id} and returns `*anthropic.BetaManagedAgentsDeletedVault`. `Archive` sends POST /v1/vaults/{vault_id}/archive and returns `*anthropic.BetaManagedAgentsVault`. Because the return types differ, Rafael's script keeps a separate variable for each branch.